The `read:plugins` scope opens all of the Plugins API's `GET` endpoints to an Enterprise Admin API key in a Claude Enterprise organization. Archive downloads are among them, through `GET /v1/organizations/plugins/{plugin_id}/versions/{version}/content`. The scope also grants marketplace validation, which checks marketplace content before it is connected, even though those two endpoints use `POST`: `/v1/organizations/plugin_marketplaces/validate_repository` and `/v1/organizations/plugin_marketplaces/validate_archive`. A marketplace is a container of plugins.